**Building an MCP server that serves skills to Claude Code. What does it need to say about the skill's files?**

Have your MCP (Model Context Protocol) server list all of the files that make up each skill, and give the SHA-256 digest for every one of them. The MCP Skills extension, documented at https://modelcontextprotocol.io/extensions/skills/overview, describes how to do this.

The file listing is one of several things to check before you serve a skill this way. An MCP skill in Claude Code also lacks some features that plugin skills have, such as the `allowed-tools` field and `!` commands, and you should confirm which users can use MCP skills at all.